The usage dashboard for a travel-itinerary agent shows a run that spent somewhat more than the 64,000 tokens its developer allotted. He had expected the Claude API to halt the run at that number.

He was using a task budget, a beta Messages API feature that gives Claude a token allowance for a whole agentic loop. It lives in `output_config.task_budget` and is advisory: the API does not stop Claude at the budget. The enforced limit is `max_tokens`, which caps each request and ends the response with `stop_reason: "max_tokens"`. This Python SDK call to Claude Opus 5.6 sets both:

```python
client = anthropic.Anthropic()

with client.beta.messages.stream(
    model="claude-opus-5-6",
    max_tokens=128000,
    output_config={"task_budget": {"type": "tokens", "total": 64000}},
    messages=[{"role": "user", "content": "Plan a ten-day trip through Portugal."}],
    betas=["task-budgets-2026-03-13"],
) as stream:
    response = stream.get_final_message()
```

Here 64,000 is a target for Claude to pace against, and 128,000 is the hard ceiling per request.